Arjun, a backend developer, asked Claude to fetch a file from his team's bucket using an address with no region in it. The call failed with HTTP 502 and `injection failed`, although the AWS sign-in had succeeded.

His role is connected through Claude Tag's federated agent access, where Agent Proxy signs AWS requests and reads both the service and the signing region from the hostname. Apart from certain services that it signs with no region, the region must be the last label before `amazonaws.com`:

```
service.region.amazonaws.com
my-bucket.s3.us-east-1.amazonaws.com
api.ecr.us-east-1.amazonaws.com
```

Arjun has Claude switch to the service's regional endpoint, `service.region.amazonaws.com`, or for S3 also `bucket.s3.region.amazonaws.com`. That host must be in the connection's **Allowed hosts**. Changing a federated connection needs an organization Owner or an admin with full Claude Tag management permission.